For a car dealership's service-desk assistant, a developer writes a counter for lookups that take too long and keys it to the code that sounds right, `execution_time_exceeded`. The counter stays at zero.

The Claude API defines that value, but the tool search tool, which Claude uses to find deferred tools, doesn't return it. A timeout is reported as `unavailable`. Failed searches arrive in a 200 response as a `tool_search_tool_result_error`, and the `error_code` values to handle are these:

| `error_code` | Meaning |
|---|---|
| `invalid_tool_input` | The search input was invalid, for example a malformed regex or a pattern over the 200-character limit |
| `unavailable` | The search couldn't run, for example because it timed out or the service was unavailable |
| `too_many_requests` | The rate limit for tool search operations was exceeded |

The counter should watch `unavailable`, bearing in mind that this code covers service unavailability as well as timeouts.